**What does the Zoom plugin's Hello World Zoom App show outside Zoom, or if the SDK never responds?**

The example, from the partner-built Zoom plugin for Claude (anthropics/knowledge-work-plugins), covers both cases. Its `init()` function wraps Zoom Apps SDK initialization in a try/catch, and on an error it shows "Not running inside Zoom client" with an Install App link to `/install`, the route that starts Zoom OAuth.

A 3-second timeout is the second fallback. If the page still reads "Loading..." by then, it shows "SDK timed out" with the same install link:

```javascript
document.addEventListener('DOMContentLoaded', () => {
  init();
  setTimeout(() => {
    if (document.getElementById('content').textContent === 'Loading...') {
      document.getElementById('content').innerHTML =
        '<div class="error">SDK timed out. <a href="/install">Install App</a></div>';
    }
  }, 3000);
});
```